# Questions About What Claude Code 2.1.323 Keeps, Saves and Ignores

**I chose "don't ask again", so why was the rule gone in my next session?**
Claude Code 2.1.323 keeps an allow rule for the session only, without saving it, in two cases. One is a rule that looks like it holds a secret. The other is a rule that would be saved to a `settings.local.json` tracked by git.

**I have an allow rule. Why does an artifact update still prompt me?**
The audience of the artifact decides this. Since 2.1.323, an update asks first if people outside your organization can see the artifact, or if Claude can't check who can see it. The allow rule doesn't suppress that prompt.

**I granted write access to a path, but the Bash sandbox ignores it. What happened?**
Check whether the grant goes through a symlink. On macOS, Linux and WSL, the sandbox disregards write access granted through a symlink in a writable folder if the link leads elsewhere or to a path that is missing. Grant the real path.

**Does `claude rm` erase my conversation?**
According to the command's help, the conversation is kept and `claude --resume` lists it. Version 2.1.323 changed the wording in `claude rm` and in the agents view to say that a session is removed from the list, not deleted.

**Which of these can be fixed by changing a path?**
The sandbox case can, by naming the real location instead of the link. The session-only rule depends on what the rule appears to contain and on whether git tracks `settings.local.json`, and the artifact prompt depends on who can see the artifact.